Paid and free tiers share one backend in a market-research assistant. Paid users can have Claude look things up online and read specific pages; when a trial expires mid-conversation, both abilities vanish from the request. The long cached system prompt then gets written again.

The two abilities are the web search tool and the web fetch tool, and on the Claude API they share one prompt caching consideration: enabling or disabling either invalidates the system and messages caches. Prompt caching works on a prefix ordered `tools` → `system` → `messages`, so this toggle costs the instructions and the conversation history.

Settle the web tools when a conversation starts and hold them steady, applying tier changes to new conversations. On models with preserved thinking, adding web search also invalidates later thinking blocks, and sending them back can return a 400 error; changing tools by appending a message avoids it.